**Glossary of terms for Claude search result blocks**

*RAG (Retrieval-Augmented Generation).* An application pattern in which content is fetched and handed to Claude, which answers from it. When those answers must be credited to your own documents, Claude Platform's tool for the job is the search result block.

*Search result block.* A content block whose `type` is the string `"search_result"`. On supported models such as claude-opus-5, Claude cites it in the same manner as it cites a web search result.

*`source`.* A required string saying where the content came from. Stability is the only demand: `https://docs.company.com/product-guide` works, and so does a private key like `kb://article-1234`. Each citation repeats the value you wrote here.

*`title`.* A required string that describes the result. It travels into every citation alongside `source`.

*`content`.* A required array holding the material itself. Only text blocks belong in it, each with `type` set to `"text"` and a `text` string that is not empty. Pictures and other media have no place in this array.

*`citations`.* An optional object that configures citing for the block.

*`cache_control`.* An optional object for cache settings, such as `{"type": "ephemeral"}`.

All six fields together:

```json
{
  "type": "search_result",
  "source": "kb://article-1234",
  "title": "Replacing the filter cartridge",
  "content": [
    {"type": "text", "text": "Twist the cartridge left and pull it out."}
  ],
  "citations": {"enabled": true},
  "cache_control": {"type": "ephemeral"}
}
```

Four of these keys (`type`, `source`, `title`, `content`) must always be present. The last two may be dropped.